Callable tools on a Model Context Protocol (MCP) server are advertised through a key in its capabilities object. A server that has tools and nothing more to say about them sends the baseline `{ "tools": {} }`. One that can also notify clients when its tool list changes adds a flag:

```json
{ "tools": { "listChanged": true } }
```

In the 2026-07-28 schema this is the optional `tools` field of `ServerCapabilities`, and `listChanged` is its only defined flag.